**Fetching one compliance review item from Rust (beta)**

A single compliance review item is addressed by its ID at `GET /v1/compliance/review/items/{item_id}`. In the Anthropic Rust SDK, the awaited response to that request is typed as `BetaComplianceReviewItem`. Enumerating items isn't possible through a dedicated call, because the SDK defines no list method for them. The one available operation is `retrieve(ItemRetrieveParams)`, found on the beta accessor `client.beta().compliance().review().items()`.

```text
retrieve(ItemRetrieveParams)  -> BetaComplianceReviewItem
```